**Q: I'm building a web app on Zoom's Video SDK and I use Claude. Does the Zoom plugin have anything on recording sessions?**

Yes. The partner-built Zoom plugin in Anthropic's knowledge-work-plugins GitHub repository has a video-sdk skill, and that skill contains a guide to controlling cloud recording in the Zoom Video SDK for Web. The file is `partner-built/zoom-plugin/skills/video-sdk/web/examples/recording.md`.

The guide shows how to start, stop, pause and resume a cloud recording and how to check the current recording status. It also covers recording events and individual recording consent, where participants accept or decline being recorded. Each topic comes with code examples, and the guide combines these operations into an example class named `RecordingManager`.